3D Print Designer is a plugin listed in the Claude marketplace. A user describes in words the part that they need, for example a bracket, a box or a spacer, and receives a file of that part for their 3D printer. The file comes in STL or 3MF format. The plugin's listing offers an "Add to Claude" link.